Twenty-five work items is the most that the poll-and-ack loop takes in the claude-quickstarts Cloudflare Containers demo; the loop otherwise continues until the queue is empty. Before it begins, the incoming request has to be a POST, fit under a 1 MiB body cap, and pass a signature check. During the loop, items with the wrong environment or a wrong ID shape are passed over. All of this logic belongs to the demo's Worker, defined in `src/index.ts`.